**Missed developments and unread digests in regulatory-legal**

A regulatory monitor can be miscalibrated in two directions. If its filter is too tight, the user misses things, and if it is too loose, the user stops reading the digests. According to the `/regulatory-legal:cold-start-interview` skill in Anthropic's claude-for-legal repository, one setting governs both failures, which is why Claude is told to point to it when presenting the finished watchlist. That setting is the materiality threshold, the user's definition of what counts as material.